Leila manages customer support operations and is drafting a project brief for developers who will connect her team's tools to Zoom. She wants to know in advance what a planning answer from Claude will contain, so she can see whether it covers her brief.

When Claude uses plan-zoom-product, a skill in the Zoom plugin from the anthropics/knowledge-work-plugins repository, the output is specified in five parts:

1. Recommended Zoom surface
2. Supporting components required
3. Key tradeoffs and constraints
4. Suggested implementation sequence
5. Relevant skill links for the next step

A surface is the Zoom product or interface to build on, such as Phone or Contact Center. From these five parts Leila learns what to build on, what else is required, which limits apply, what order the work could follow, and which skills to turn to afterward.